How does an agent differ from a workflow, and what separates a truly agentic system from traditional automation? Anthropic and Mesh-AI address both questions in a webinar about building AI agents with Claude, and they pair them with a look at the philosophical foundations of "agency." The session that covers this conceptual ground is available on demand under the name "Building with Claude in Europe: Agent Fundamentals."